**Two Google Slides sessions, two different labels**

One Claude Enterprise user last touched a Claude add-in session in Google Slides in September 2026, and another returned to a similar session in November 2026. In the Compliance API's local session list, the first can show plain `office_agents`, while the second shows `office_agents/google_slides`. Recording of the Google-specific values started on October 5, 2026, and sessions last active on or before that day can lack them until the user resumes work there. The cause is that `product_surface` reflects a session's most recent activity.